A developer at a travel booking company keeps getting bug reports about trips that cross midnight. Her date-handling file has a few tests, all for ordinary daytime bookings, and she wants coverage aimed at the awkward cases.

Claude Code, Anthropic's AI coding agent, can write those tests. The Claude Code communications kit suggests a prompt that names two things, the file to test and the scenario to probe:

```
write tests for [file] that cover the edge cases around [scenario]
```

Her version would be "write tests for booking_dates.py that cover the edge cases around trips that cross midnight." The file tells Claude Code what to test, and the scenario tells it which edge cases matter. Creating the test file is an edit, so a permission prompt gates it.